**The `permission_policy` values that decide who sees a built-in tool call**

`permission_policy` (Java, PHP: `permissionPolicy`; C#, Go: `PermissionPolicy`) is set per tool in Claude Managed Agents (beta). With `always_ask`, your client reviews every built-in tool call, which is the role a `PreToolUse` or `PostToolUse` hook could play in the Claude Agent SDK. With `auto`, the server evaluates each call instead, and a call that it evaluates as safe runs without reaching your client. Calls that pause for approval are answered with a `user.tool_confirmation` event.